**Q: I'm building an inventory of our Claude plugins. My understanding is that the list endpoint only shows the ones in our organization's own marketplaces. Is that so?**

No, it covers more than that. The Claude API's beta List Plugins endpoint lists the Plugins created under the organization, and that includes two groups: those in the organization's own plugin marketplaces and those in members' personal plugin marketplaces. Results come newest first. To look up a single Plugin by its ID, use Get Plugin.

```
GET /v1/organizations/plugins
GET /v1/organizations/plugins/{plugin_id}
```

Your inventory from the first request will include members' personal-marketplace Plugins alongside the organization's.